**What `authorization_token` covers in a GitHub session (Claude Managed Agents, Ruby SDK)**

`authorization_token` is a field of the `github_repository` resource in Claude Managed Agents (beta), and it holds the token for the repository being mounted. It is separate from the credential for the GitHub MCP server. That credential is kept in a vault, a container for MCP credentials, which the session attaches through `vault_ids`. One Ruby call can set both.

```ruby
session = client.beta.sessions.create(
  agent: agent.id,
  environment_id: environment.id,
  async_tools: {type: "enabled"},
  vault_ids: [vault.id],   # vault with the GitHub MCP credential
  resources: [
    {
      type: "github_repository",
      url: "https://github.com/org/repo",
      mount_path: "/workspace/repo",
      authorization_token: "ghp_your_github_token"   # repository token
    }
  ]
)
```